**Q: I've seen enough bad data feeds to be wary. Does Claude for Financial Advisors have anything that vets a household's numbers before it calculates drift or tax figures?**

Yes, a component named `holdings-sanity`. It runs seven data-sanity checks over one household's holdings and performance data. The timing is part of its definition: the checks run before any drift or tax figure is computed from that data. Among the seven are temporal, magnitude, aggregation, reconciliation and completeness checks. Its scope is a single household. The Claude for Financial Advisors plugin leaves judgment and the recommendation to the advisor.